**Q: For Linked billing, do I have to add the beta header to every Claude API call my service makes?**

No. Linked billing, which lets your customers pay for Claude usage in your product through their own Claude organization, is in beta on the Claude API. Its beta header value is:

```
user-profiles-billing-2026-10-01
```

That header is required only on requests that include `billing_policy`. If a request from your service doesn't send `billing_policy`, it doesn't need this header, so there is no reason to attach it across your whole integration. A simple rule for your client code is to set `user-profiles-billing-2026-10-01` in the same place where you set `billing_policy`.